Twelve tools enabled by default plus three that are available only through feature flags make a total of 15 MCP tools. A user whose feature flags have not been turned on therefore works with the default 12. These are the tool counts for the plugin that connects Claude Code to an Atlan data catalog through the Atlan MCP server, listed in the Claude plugin marketplace as Atlan.